A family-history research tool starts each session on Claude Sonnet 5.6 and passes tangled census puzzles to Claude Opus 5.6. At the handover, it condenses the earlier exchanges into a short recap, on the theory that a new model means a fresh start.

Both models follow the same rule: conversations must be append-only. New turns go on the end, and earlier turns stay unchanged even when a conversation switches models. When a thinking block is sent back, the API runs a prefix check on the `system` prompt, `tools`, and messages before it, and by default a change returns a 400 error. The tool should hand over the history as it stands.

A second part of the product leaves its history to the Claude Agent SDK. Where a product like that manages the history, the developer needs to find out whether the prefix check affects it.